**Decision guide: how does a reminder reach the customer?**

The invoice-chase skill in Anthropic's Small Business plugin picks a delivery route for each payment reminder. These questions reproduce its logic.

**Did the invoice originate in PayPal?** It sends directly through PayPal, once the owner approves.

**Is it a Stripe invoice?** Stripe's own reminder is used, again with approval.

**Is Gmail or Microsoft 365 connected?** Everything else is queued as a real draft in the owner's mailbox. The skill considers this a meaningful improvement over handing back text, because the draft lands in the folder where the owner already works and the thread history is kept intact.

**Is there no mail connector?** The reminder comes back as copy formatted to paste.

**Did the balance come from MYOB?** There is a step to take before drafting. MYOB returns customer names and what they owe, with no email address or phone number attached. Claude is told to find each name among the contacts in Gmail, Microsoft 365 or the CRM. Where there is no match, it says so by name, in wording such as "three customers on the list have no email on file", instead of quietly dropping them from the run.

**Does the owner want a pay link for an invoice that exists only in the ledger?** With Airwallex, the owner can ask for one. Claude uses `create_payment_link`, supplying `title`, `amount` and `currency`, setting `reference` and `metadata` to the ledger invoice number, and passing no `shopper_email`. The link is minted inside the batch approval, the point at which the owner approves a batch of reminders, and never on its own.